**Matching a user's answer to the MCP server's question**

A server that asks for user input during a tool call needs to tell which answer belongs to which question. Shared keys solve this: if the server labels an elicitation request `github_login` in its `inputRequests`, the client files the reply under `github_login` too. The reply states that the user accepted and carries values shaped by the `requestedSchema`, here an object with a string `name`. The field that holds these keyed replies is `inputResponses`, shown in the examples of Model Context Protocol SEP-2322 (created 2026-02-03, Final, preserved as a historical design record).

```json
"github_login": { "action": "accept", "content": { "name": "octocat" } }
```